Amara's report says that a Claude Code access policy covers exactly 100 repositories. She runs developer tooling at a media group, and she remembers her team granting well over that number. The report simply counts the items in a list.

The round figure comes from a cap. In the Compliance API feed (GET `/v1/compliance/activities`), a `ccr_agent_proxy_profile_created` activity describes a new agent proxy profile, which is a named bundle of access policy. Within each `github_access` entry, `repos` (names) and `repo_ids` (numeric IDs) include at most 100 entries.

Two fields in the same entry correct the report. `repos_truncated` indicates that some granted repositories were omitted, and `repo_count` gives the total number that the profile can read and write to, omitted ones included. An excerpt with sample values:

```json
{
  "access_mode": "list",
  "repo_count": 140,
  "repos_truncated": true
}
```

Amara switches her total to `repo_count`.